**How often should a prompt be audited?**

*Quarterly? Yearly? I'm writing a maintenance runbook for our Claude API integration and need a trigger.*

Use the model change as the trigger. Audit once now, against the Claude model you currently run, and repeat the audit every time you change models. Each model generation responds to prompts differently, so a long-lived prompt gathers text that was written for models you have since dropped. Clearing it out cuts spend without losing quality.

Widen the runbook entry beyond the main prompt: tool descriptions and skills tend to carry the same stale patterns and are worth auditing too. In Claude Code, the `/claude-api prompt-audit` command runs the audit on a project's prompts and request code.